**`base64 -d` chokes on a Claude Tag token I captured. How do I read the claims?**

JWT payloads use base64url encoding, which is why plain `base64 -d` often fails on them. The claims of a Claude Tag Federated agent access identity token are in the middle segment. With the token in `$TOKEN`, this Python one-liner restores the padding, decodes the segment, and prints the JSON:

```bash
python3 -c 'import base64,json,sys; p=sys.argv[1].split(".")[1]; print(json.dumps(json.loads(base64.urlsafe_b64decode(p + "=" * (-len(p) % 4))), indent=2))' "$TOKEN"
```

Treat it as a debugging aid. Decoding verifies nothing, so the signature, issuer, audience, expiry, and subject checks still have to happen before you trust what it prints. Don't write the token to your logs.